Downloads from SSH hosts and WSL in Claude Desktop's Code opened up by default in v6.6395.0, released 2026-11-17: with the setting left unset, every file type except blocked ones was allowed. Four kinds of management held the behavior at `limited`, namely device policy for the app, a configuration server, the Admin Console and managed Claude Code settings. Deployments relying on a script-installed file got no such treatment and needed `limited` written into the file explicitly. The setting was the beta key `remoteFileDownloads`, at `codeSurface.remoteFileDownloads` in JSON.